An engineering manager put only salaries into her headcount request, and finance sent it back asking for the full first-year cost. She needs a way to organize the missing items.

The sample hiring report `hiring_decision.md` in anthropics/claude-cookbooks shows a method, using invented figures for the fictional TechStart Inc. It separates costs paid once per hire from costs that recur.

One-time costs per engineer are a $30,000 recruiting fee, $5,000 for onboarding and $8,000 for equipment and setup. That makes $43,000 each, or $129,000 for three engineers.

Recurring annual costs per engineer are listed as $200,000 base salary, $60,000 for benefits and taxes (30% of salary) and $20,000 of equity value. The report gives $780,000 a year for all three, which equals three times salary plus benefits and taxes.

Adding the one-time costs to one year of recurring costs gives the first-year total investment: $129,000 + $780,000 = $909,000.